An infrastructure engineer keeps the `tui` setting at `default` and runs a migration in a background session of Claude Code. She notices that the session uses the fullscreen layout anyway, yet the pane of uncommitted changes did not open after Claude's first edit, although her terminal is very wide.

Both observations match how Claude Code behaves. A background session is fullscreen even where `tui` is `default`. In such a session, the `diff` mod's pane opens by itself only if the person kept it open before. She had never done so, and so it stayed shut. To see the changes she types `/diff`, which opens the pane in a background session just as it does anywhere else.